Every pause is noticeable in the language-learning app that Yuki designs, because learners type a sentence and expect a correction right away. Her colleague has a different problem: a larger system with many small helper agents, each doing one narrow job under a bigger model. Both want speed and low cost.

The same model on the Claude Platform answers both questions. Anthropic describes Claude Haiku 5.5 as its "Fastest, most cost-effective model" and names two uses for it. The first is real-time, latency-sensitive product experiences, meaning features where response delay matters, as in Yuki's app. The second is sub-agents inside larger multi-model systems, which is her colleague's design. In Anthropic's lineup, Haiku 5.5 sits alongside Fable 5.1, Opus 5.5 and Sonnet 5.5, and for prompts of 100K tokens or fewer it costs $0.10 per million input tokens.